Every Friday afternoon Callum queues several bug fixes to run unattended. He used to come back on Monday to finished code and a question about whether to commit it, which left him doing the git steps for each fix.

Background agents in Claude Code took over those steps in version 2.1.198 (July 1, 2026). Agents launched from `claude agents` were changed to commit, push and open a draft PR (pull request) when they finished code work in a worktree, instead of stopping to ask. A worktree is a separate git checkout of the repository.

To get this result, Callum starts the fixes from `claude agents` and has the code work happen in a worktree, since the change was stated for those conditions. He should expect the work to be pushed without a confirmation question, and the pull requests to arrive as drafts.